**Design note: a document intake service built on the Claude API**

*Goal.* The service receives business files and asks Claude to extract key information from legal documents, analyze the charts and tables in financial reports, and convert the findings into structured formats. These are standard uses of Claude's PDF support, which also covers help with translation should that be added later. Questions may address text, pictures, charts, or tables.

*Model choice.* PDF processing is a stable feature available on all active Claude models, so the need to read PDFs does not narrow the choice among them. The feature is eligible for zero data retention (ZDR), with restrictions for Covered Models.

*Routing by file type.* Files go to Claude in `document` content blocks of the Messages API, and the intake step sorts them into three paths:

- PDFs are sent as they are, provided they are standard files without a password or encryption.
- Plain text files such as .txt, .csv, and .md need no conversion. The service uploads them to the Files API under the MIME type `text/plain` and places the resulting `file_id` in the block.
- Binary formats such as .xlsx and .docx cannot go into a document block. The service converts them to text or PDF beforehand.

*Deployment.* The text path depends on `file_id` references. If the service moves to Microsoft Foundry, where PDF support is also stable, `file_id` sources work only with a Hosted on Anthropic deployment.

*Quality expectations.* Because PDF reading is built on Claude's vision capabilities, the team treats the limitations of other vision tasks as applying here.